**Does a chat's retention clock start when I create it?**

*Claude Enterprise, custom retention is on. Is the countdown from the day a chat was opened?*

It runs from the last message, not the first. Custom data retention on the Claude Enterprise plan is based on the last observed activity, and for a chat that means the time of the most recent message in the conversation. Suppose you opened a chat in January and sent your latest message in March: the retention period, meaning how long the chat is stored before deletion, counts from that March message. One caveat applies if your organization also set a custom period for projects, since project retention periods supersede the custom periods for chats.